**Q: Has Anthropic written up how it ports big codebases to another language with AI agents? What's the main idea?**

Yes. On July 16, 2026, Anthropic published "How Anthropic runs large-scale code migrations with Claude Code," a step-by-step guide to running large code migrations with AI agents. It describes the six-step process that Anthropic says it now uses, drawn from what its own migrations taught it, including Bun's million-line port from Zig to Rust. The guide states its core insight this way: "you don't fix the code. You fix the process (loop) that produced the code." When a migration's output is wrong, the thing to correct is the loop that generated it.